Samuel, a systems administrator at an agricultural cooperative, added a line that deletes temporary files when his launch script ends. Since then, brief outages block sessions again.

His script is a shell `spawn-runner` hook, which starts runners on demand in Claude Code self-hosted environments (public beta on Team and Enterprise plans). It already had an `EXIT` trap that turns failures into the retryable exit 1 unless a `permanent` helper function has set `PERMANENT`. A second `trap ... EXIT` replaces the first, so Samuel must merge them. Cleanup commands go directly after `rc=$?;`, each ending with `|| true;`:

```bash
trap 'rc=$?; your-cleanup-command || true; [ "$rc" -eq 0 ] || [ -n "${PERMANENT:-}" ] || exit 1' EXIT
```

His own command replaces `your-cleanup-command`. Cleanup then runs on failure as well as on success, and a failing cleanup command doesn't set the hook's exit status.